Changing a `.tex` file that Claude sent in a Claude Science chat takes three steps on Enterprise plans, and on any plan where the file shows an **Edit** button: choose **Edit**, revise the document, then choose **Done**. Users on Pro, Max, Ultra and most Team plans land straight in an editor when they open the file. For Team and Enterprise organizations, **Artifacts** must be on before anyone can use this LaTeX editor.